A puzzle-box maker's catalog agent uses the shop's own pricing function alongside tools the shop didn't write. Pricing requests get answered, but sometimes the agent sits paused and no approval prompt appears.

The loop listens for only one event type. In Claude Managed Agents, `agent.custom_tool_use` covers the developer's own functions. Built-in tool calls arrive as `agent.tool_use` and MCP tool calls as `agent.mcp_tool_use`. They need their own branch in the TypeScript loop's `switch (event.type)`, sending a confirmation when `evaluated_permission` is `"ask"`:

```typescript
case "agent.tool_use":
case "agent.mcp_tool_use":
  if (event.evaluated_permission === "ask") {
    await client.beta.sessions.events.send(session.id, {
      events: [
        {
          type: "user.tool_confirmation",
          tool_use_id: event.id,
          result: (await approve(event)) ? "allow" : "deny",
        },
      ],
    });
  }
  break;
```

The developer writes `approve()` to ask a person or apply a rule. It should deny when nobody is watching, and never allow every paused call.